The `/brief` skill in Anthropic's legal plugin scans connected tools such as email, chat and calendar, and some of them may be unavailable. One of its general notes, which apply across the daily, topic and incident modes, tells Claude to note such gaps prominently. The stated reason is so that the user knows what was not checked.